Giving a Zoom Contact Center user a skill, or taking one away, goes through the Assign user's skills and Unassign user's skill APIs. The Zoom plugin's `classic-scopes.md` reference (anthropics/knowledge-work-plugins) places them with the create, update and delete APIs for skills and skill categories, under the classic OAuth scope `contact_center_skill:write:admin`. Checking a user's current skills with List user's skills, or getting and listing skills and skill categories, is associated instead with `contact_center_skill:read:admin`.